Naming the workspace in the request is how routing works on two cloud platforms. Claude Platform on AWS reads it from the `anthropic-workspace-id` header, while Claude Models on Google Cloud (Anthropic managed) takes it from the base URL. Anthropic's API key types play no part on either one. The Claude API follows a different rule: there, the workspace that a request lands in depends on the type and scope of the Developer API key that it carries.